A brand manager who is not a lawyer runs a name screen without saying which countries matter. She wonders how the tool will pick jurisdictions and whether it knows her role.

The `clearance` skill in the `ip-legal` plugin of Anthropic's anthropics/claude-for-legal repository gets both from the practice profile, which it reads before running:

```
~/.claude/plugins/config/claude-for-legal/ip-legal/CLAUDE.md
```

It pulls four things from that file:

- **Role**, lawyer or non-lawyer, which changes the work-product header and the non-lawyer gate.
- **Registered in** and **enforce where**, the default jurisdictions when the user names none.
- **Integrations** available, such as CourtListener, Solve Intelligence or Descrybe.
- **Decision posture** on subjective legal calls.

If her profile lists her as a non-lawyer, the memo ends with the non-lawyer gate, and the jurisdictions come from the profile's entries.